Planning, review, ticket triaging and incident response can all be supported by codebase understanding delivered in Slack, with no switching between tools. The product that offers this is CodeRabbit, the Claude-powered code review platform, whose Claude Marketplace listing describes the capability as bringing code intelligence into a team's workflow.